**Sending fixed labels to your own proxy**

An infrastructure engineer at a publishing house operates a Claude apps gateway. Between the gateway and the model provider sits a proxy that his team runs, and it expects the same fixed labels on each request. He is looking for a place in the gateway's configuration to supply them.

The place is the upstream entry. Claude Code 2.1.277 added an optional `headers:` map on Claude apps gateway upstreams. Its purpose is to send static headers to a proxy that the operator runs in front of a provider, which matches his layout.

He adds `headers:` to the upstream that points at his proxy and lists the headers there. Because they are static, the map suits values that stay the same. The map is optional, so his other upstreams can go without it.